**When is the compaction trigger evaluated if server tools are running?**

*Q: Research agent on the Claude Messages API using web search. Is the token threshold tested only when my request arrives, or also while searches pile up results?*

A: It is tested during the request as well. When threshold compaction (beta, `compact-2026-01-12`, edit type `compact_20260112`) is combined with server tools such as web search, the API checks the trigger at the start of every sampling iteration. As a result, one request might compact more than once. Whether it does depends on two things: the trigger threshold you configured (150,000 input tokens by default) and how much output is generated. Each compaction needs an additional sampling step that counts toward billing and rate limits, so total the entries in `usage.iterations` when measuring such a request.